Network conditions and cost decide how a Zoom meeting bot should recover from a dropped connection. High latency (international connections) calls for a longer first wait, and a low-latency local network for a shorter one. Unstable networks and critical meetings warrant more reconnection tries, whereas batch or cost-sensitive jobs warrant fewer. The partner-built Zoom plugin's Linux Meeting SDK bot guide ties the wait to `reconnect_base_delay_ms` (default 2000) and the try count to `reconnect_max_attempts` (default 3).